`output-300k-2026-03-24` is a beta header for the Message Batches API that permits up to 300k output tokens. The models that support it are Claude Opus 5.5, Claude Opus 5, Claude Sonnet 5.5, Claude Sonnet 5, Claude Haiku 5.5, Claude Opus 4.8, Claude Opus 4.7, Claude Opus 4.6 and Claude Sonnet 4.6. Claude Opus 5.6 is absent from that list.